**Anthropic tokens in an Agent Proxy setup**

In a Claude Code setup with a self-hosted Agent Proxy, the term "Anthropic tokens" refers to the runner and session tokens that the Anthropic API accepts directly. A runner is the pod, VM, or container that takes a session, and a session is the Claude Code process doing the work. The proxy holds the Anthropic tokens for both in memory.